**`cursor` when re-subscribing to an existing webhook key**

`cursor`, supplied to `events/subscribe` for an existing subscription key, is treated as the client's last persisted position in the MCP Events Extension proposal (SEP-3415, 2026-10-05). If the webhook subscription is live and the cursor is at or behind the current in-flight position, it is a no-op. If the subscription has lapsed or the server restarted, delivery starts or restarts from that position. The server does not store the value beyond initiating delivery.

```jsonc
"cursor": "cursor_xyz"
```